The 3-statement-model skill in Anthropic's anthropics/financial-services repository tells Claude to build scenario analysis around a scenario toggle, a dropdown in the Assumptions tab, used with CHOOSE or INDEX/MATCH formulas. It describes three scenarios. The Base Case is management guidance or consensus estimates. The Upside Case is above-guidance growth with margin expansion. The Downside Case is below-trend growth with margin compression.